**`trade-study-report` and the three analysis states**

`trade-study-report`, the skill that consumes the variant manifest in Anthropic's claude-for-manufacturing plugin, must distinguish three states of the `analysis_results` field. When it is absent on every row, no analysis has been run, and the skill produces the scored comparison clearly marked judgment-based, not analysis-based. When it is present on some rows, the skill scores what is analyzed, reports the gap and never imputes a score. When it is present on all rows, the skill scores normally, citing each result to its source.